A plumber's daughter with no coding background watches her father's skill go unrecognized and wonders whether someone like her could build a tool around it. Benjamin Torralbo, a 20-year-old from Chiloé, Chile, with no prior programming experience, did that and won the "Keep Thinking" Prize at Anthropic's Built with Opus 4.7 Claude Code hackathon. He grew up apprenticing with his father, Juan Rodrigo Torralbo, a certified Maestro Mayor carpenter. "My father has 30 years of craft, has restored UNESCO-listed churches, but is still invisible to the Chilean system, like hundreds of thousands of other tradespeople," Benjamin says. His web app, MaestrIA, addresses both sides: it gives ordinary people master-level home repair diagnostics and gives skilled tradespeople a way to demonstrate their expertise.